Rakuten is one of the customers that Anthropic names as shipping agents in production with Claude Managed Agents, its suite of composable APIs for building and deploying production-grade agents. According to Anthropic, Rakuten used Managed Agents to ship specialist agents across four areas: product, sales, marketing, and finance. Each of those agents was live within about a week.